Riders open a city transit app for different reasons, and its developer wants four behaviors from Claude Haiku 5.5: free chat, a greeting with no lookups, a search box that always triggers some lookup, and a button that always fetches departures.

All four map to `tool_choice`, the Messages API parameter that controls whether Claude calls a tool.

| Screen | Type | Effect |
| --- | --- | --- |
| Free chat | `auto` | The default; Claude determines whether to call a tool |
| Greeting | `none` | Tool calls are prevented |
| Search box | `any` | One of the provided tools must be called |
| Departures button | `tool` | The named tool must be called |

The two forcing types have limits. Claude Haiku 5.5 accepts them, but on models that don't, such as Claude Opus 5.6, `any` and `tool` return a 400 error. Manual extended thinking (`thinking: {"type": "enabled"}`) makes forcing impossible on any model.